**Which EFS check results can't I resolve myself? Trying to work out when to pull in Anthropic.**

Two outcomes of the setup check send you to your Anthropic account team before any real traffic starts. This applies to Enterprise Frontier Safeguards (EFS, in beta) on Claude Models on Google Cloud (Anthropic managed).

1. **The bucket already receives data from another workspace.** Normally, new objects arriving after your test requests show that the bucket selection took effect. With another workspace writing to that bucket, they don't show it, so ask the account team.
2. **The Claude Console doesn't list your bucket.** On the Workspaces page, select the workspace and read **Cases, transcripts** under **Data retention**. A missing setting, or any value besides your bucket, means you contact the account team.

In both cases, production requests stay on your existing workspaces in the meantime.